**Q: Checking my understanding: for MCP app widgets, `ui://` is just a convention and the MIME type is the part that's mandatory. Correct?**

Correct. Anthropic's `build-mcp-app` skill describes the `ui://` URI scheme as a convention, but says the MIME type of a widget resource must be `RESOURCE_MIME_TYPE`. That constant comes from `@modelcontextprotocol/ext-apps/server`, and its value is `"text/html;profile=mcp-app"`. It is how the host knows to render the resource as an interactive iframe and not just display the HTML code. Set it in the contents that the resource returns, where `pickerHtml` is your HTML string:

```typescript
contents: [{
  uri: "ui://widgets/contact-picker.html",
  mimeType: RESOURCE_MIME_TYPE,
  text: pickerHtml,
}],
```